A message, canvas, file, bookmark, or pin from Claude's work in Slack can still be there after an admin deletes Claude-side data. Those items are governed by the Slack workspace's retention settings, and Slack is the place to delete them. Anthropic doesn't remove them as part of deleting its own data, and after an uninstall of the app it has no way to do so. What Anthropic holds is a separate thing: the record that Claude Tag keeps of its work.